A finance controller has spent years tuning who may approve which expenses in Workday and in what order. When staff start asking to handle approvals from inside Claude, he worries that a new way in could skip the chain he built.

The marketplace listing for Sana from Workday, the connector between Claude and Workday's Sana, speaks to this directly. It states: "Each request follows the roles, permissions, approval chains, and audit controls already configured in Workday." By the listing's account, a request made through the connector in Claude is governed by the existing Workday configuration, so the controller's approval order, the roles he assigned and the audit controls he relies on apply to it as configured.